**What is the `diligence-grid` directory in Anthropic's claude-for-legal repo for?**

It is a Claude Managed Agent template for batch document review over a virtual data room (VDR), the document store that holds a deal's contracts, board minutes, side letters and counterparty uploads. The directory sits in the GitHub repository anthropics/claude-for-legal under `managed-agent-cookbooks/`, and it is the Managed Agent cookbook for `POST /v1/agents`. It shares its source with the `corporate-legal` plugin, so the Claude Code plugin and the headless agent draw on the same system prompt and skills. The repository describes these templates as "cookbooks, not products", meaning starting points that a platform team adapts to its own systems.